Older annotations in Anthropic's Python SDK are left alone when conversion would be the only reason to edit them, but new code follows current style. A contributor takes `Callable`, `Mapping`, `Iterable`, `Iterator` and the other ABCs (abstract base classes) from `collections.abc`, and picks builtin generics over the `typing` names `List`, `Dict`, `Tuple`, `Set` and `Type`:

```python
list[str]
dict[str, Any]
tuple[int, ...]
set[str]
type[T]
```

`Optional[X]` gives way to `X | None`, and `Union[X, Y]` to `X | Y`. CLAUDE.md in anthropics/anthropic-sdk-python groups these conventions under "Modern syntax and names".